**Q: How does Claude for Manufacturing decide how to hook up a plant system it doesn't already support?**

The custom-connector skill in Anthropic's Claude for Manufacturing plugin (GitHub repository anthropics/claude-plugins-official) uses a seven-tier access ladder, a ranked list of ways to reach a system. MCP here means the Model Context Protocol. In order, the tiers are:

1. A vendor-native or hosted MCP that already exists
2. A community or third-party MCP
3. A documented API with a scoped custom MCP wrapper
4. A read-only database view or replica
5. A Zapier or iPaaS (integration platform) bridge
6. Screen-level automation, known as RPA
7. A scheduled export contract

The skill directs Claude to work down the list in order and stop at the highest rung that works.